Amazon Bedrock (bedrock-runtime) counts as its own platform for Claude Haiku 5.5, separate from Amazon Bedrock. Claude Platform on AWS is a third option, distinct from both. Each one has a different model ID for Claude Haiku 5.5:

| Platform | Model ID |
| :---- | :---- |
| Amazon Bedrock | `anthropic.claude-haiku-5-5` |
| Amazon Bedrock (bedrock-runtime) | `global.anthropic.claude-haiku-5-5` |
| Claude Platform on AWS | `claude-haiku-5-5` |